A drone surveying company has two Anthropic organizations. Its office staff use Claude Enterprise in claude.ai, and its engineers run an image-report generator on the Claude API from a Claude Console organization. The developer asked to split both bills by business unit assumed that one mechanism would cover both.

The right tool depends on the type of organization. For the Claude Enterprise organization, the fit is project tags, a beta feature: labels such as `cost_code` set to `CC-4410` that go on claude.ai projects through the Admin API and classify usage and cost by those codes. For the Claude Console organization, project tags don't apply. There the developer breaks cost down by workspace with the Usage and Cost Analytics API. The reporting job therefore has two paths, project tags for the Enterprise side and workspaces for the Console side.